**I consult for three clients: one on the Claude API, one on Claude Platform on AWS, one on Claude Enterprise. Can I reuse one Claude Code usage integration for all of them?**

No, each setup has its own route.

- **Claude API:** the Claude Code Analytics API is available here, called with Admin API credentials.
- **Claude Platform on AWS:** Claude Code usage is viewed on the **Usage** page in the Claude Console instead.
- **Claude Enterprise:** the Claude Code activity of claude.ai users is reported by a different interface, the Claude Enterprise Analytics API. It authenticates with an Analytics API key, not an Admin API key.

An integration written for the Claude Code Analytics API therefore fits only the first of those three cases.